A solo developer of a fantasy-football newsletter has a folder of one-off scripts: one creates an agent, one sets up its environment, one uploads skills. Nobody, the developer included, can say which script produced what is live.

The `ant` CLI's `ant apply` command addresses this for Claude Managed Agents (beta). Agents, environments and skills are kept as version-controlled files, and `ant apply` syncs them. It works with `claude-lock.json`, where it records the agent's ID, so each newsletter run can load that ID and create a session.

```
ant apply
```

To change an agent managed this way, edit its file and run the command again. An update made outside the files makes the next `ant apply` refuse to run.

The remaining ad hoc scripts can shrink too, because the CLI drives the API from the shell and offers `--transform` and `@file` inlining.